**Q: I keep pasting diffs by hand into the Engineering plugin's code review. What would I gain by connecting our source control tool?**

Two things. When a source control connector is connected, the code-review skill in Anthropic's Engineering plugin (repository anthropics/knowledge-work-plugins) tells Claude to pull the PR (pull request) diff automatically from the URL, and to check CI status and test results. The first of these replaces the manual pasting you describe. In the skill file, the connector is written as the placeholder `~~source control`. Both behaviors depend on that connector being connected; without it, the skill's standalone mode still works from a pasted diff, a PR URL or a pointer to files.